**The `flows` and `queues` sub-paths under Zoom Contact Center operating hours**

Business hours and closure sets in the Zoom Contact Center API each have a `/flows` and a `/queues` sub-path. A GET on `/flows` lists the flows of those business hours or that closure set, and a GET on `/queues` lists the queues. The Zoom plugin in Anthropic's knowledge-work-plugins repository records four such operations under the Operating Hours tag:

```
GET /contact_center/business_hours/{businessHourId}/flows    listBusinessHourFlows
GET /contact_center/business_hours/{businessHourId}/queues   listBusinessHourQueues
GET /contact_center/closures/{closureSetId}/flows            listClosureSetFlows
GET /contact_center/closures/{closureSetId}/queues           listClosureSetQueues
```